**Customer drawing and data masking in a short Zoom Cobrowse configuration**

To let a customer draw during a cobrowse session and to choose a masking type, two settings are enough in the first configuration shown by the Zoom plugin for Claude (partner-built, in anthropics/knowledge-work-plugins). Its Cobrowse SDK get-started guide turns on customer annotation and picks the mask type `'all_input'` under `piiMask`. The resulting object goes ahead of the callback, as argument one of `ZoomCobrowseSDK.init`.

```javascript
ZoomCobrowseSDK.init(
  { allowCustomerAnnotation: true, piiMask: { maskType: 'all_input' } },
  function ({ success, session, error }) { /* ... */ }
);
```